**`--remove-session-state`**

`--remove-session-state [bool]` tells the Claude Code self-hosted runner to remove a session's per-session directories under `<base-dir>/_sessions/` when the session ends on that runner, whatever the outcome. It is off by default, pairs with `SELF_HOSTED_RUNNER_REMOVE_SESSION_STATE`, and requires Claude Code v2.1.268 or later; self-hosted environments are in public beta on Team and Enterprise plans. Removal is best-effort: the directories stay in place if the runner is killed or reaches its drain deadline before cleanup runs. With the flag on, the debug log of a failed or interrupted session isn't kept on disk.